A climbing gym's class-booking chatbot has been answering members for months. One morning the admin attaches the gym's own encryption key to the busy workspace, switches the key off at lunch as a check, and sees requests still succeeding. Was the setup wrong?

Probably not; two delays apply to a customer-managed key (CMEK), the key an organization holds in its own key management service for Anthropic to encrypt data with. First, a key attached to a Claude Platform workspace that already serves traffic can take up to a day to take effect. Attaching it before the workspace serves any traffic avoids that wait.

Second, once the key has taken effect, requests to the workspace start failing up to an hour after it is revoked or disabled. The gym's lunchtime check fell inside the first window, and even a later check could show successes for up to an hour.